"Standing consent," in an orchestration mode built on the Claude API, is a statement in the orchestration tool's description. It tells the model to author and run a workflow of parallel subagents for every substantive task without asking first. The permission lasts only while the mode is on, a state announced through mid-conversation system messages on models and platforms that support them. In Anthropic's Python example, the activation message `MODE_ENTER` narrows the exception for working alone to "Work solo only on conversational or trivial turns."